**Showing a thinking summary in a streaming interface**

A chat interface on the Claude Messages API that has a panel for Claude's thinking needs text to put in it. That text is a summary, and it is available with `display: "summarized"`. Choosing `display: "omitted"` leaves the panel blank, because each `thinking` block then streams one or more deltas that all look like this:

```json
{"type": "thinking_delta", "thinking": ""}
```

In both modes the delta type to watch for is `thinking_delta`, and the field to read is `thinking`.